`autoConnectIde` and `autoInstallIdeExtension` are Claude Code keys for working from an external terminal. `autoConnectIde` connects automatically to a running VS Code or JetBrains IDE. `autoInstallIdeExtension` lets the `/ide` command install the IDE extension. Both have the `Global config` scope, which means Claude Code keeps them in `~/.claude.json` instead of in a settings file.